Etherscan appears in the Claude marketplace as a connector for exploring blockchain data. Its listing names seven things Claude can explore through it: wallets, tokens, transactions, contracts, logs, blocks and gas. Coverage extends across 60+ EVM chains, meaning networks such as Ethereum, BNB Chain and Polygon. The listing describes Etherscan itself as "the most-used block explorer in crypto."